The Triggers and Events WG was the original name of the Model Context Protocol (MCP) group now called the Tasks and Events Working Group. Its initial charter was published on 2026-03-24 under that earlier name. "WG" stands for Working Group. Under its present name, the group continues the development of Tasks and defines how MCP servers proactively notify clients of state changes.